After an update, Rafael, a freelance mobile developer, finds that shell commands which used to be approved for running in the sandbox now bring up a prompt. An approval from a hook in one of his skills has also stopped counting.

He works in auto mode, and Claude Code 2.1.345 tightened that mode in two ways. First, auto mode checks sandboxed Bash commands like any other. The setting `sandbox.autoAllowBashIfSandboxed` no longer approves them, and an ask rule on all of `Bash` asks for them too. Rafael has such a rule, which explains his prompts.

Second, auto mode ignores approvals from hooks of skills, commands and agents. Hooks in settings and plugins can still approve, so if Rafael wants that approval to count, his settings or a plugin is the place for the hook.